**How to obtain a SMART Backend Services token in Python**

SMART Backend Services authorization is for automated system-to-system access with no user interaction. The steps below come from smart-auth.md in the fhir-developer skill of Claude for Healthcare, Anthropic's plugin in the anthropics/healthcare repository on GitHub. That file presents SMART on FHIR, built on OAuth 2.0, as the standard authorization framework for FHIR APIs. Because the plugin is experimental and not validated for clinical use, it is provided for evaluation against test or sandbox systems.

```python
now = int(time.time())
claims = {
    "iss": CLIENT_ID,
    "sub": CLIENT_ID,
    "aud": TOKEN_ENDPOINT,
    "exp": now + 300,
    "jti": str(uuid.uuid4())
}
assertion = jwt.encode(claims, PRIVATE_KEY, algorithm="RS384")

response = requests.post(TOKEN_ENDPOINT, data={
    "grant_type": "client_credentials",
    "scope": "system/*.rs",
    "client_assertion_type": "urn:ietf:params:oauth:client-assertion-type:jwt-bearer",
    "client_assertion": assertion
})
token = response.json()["access_token"]

headers = {"Authorization": f"Bearer {token}"}
patients = requests.get(f"{FHIR_BASE}/Patient", headers=headers)
```

First, build a signed JWT assertion. Both `iss` and `sub` carry the client ID, `aud` names the token endpoint, `exp` falls 300 seconds from now, and `jti` is a UUID. The private key signs it with RS384.

Second, POST the assertion to the token endpoint under the `client_credentials` grant, with a system scope such as `system/*.rs`, and read `access_token` from the reply.

Third, send the token on FHIR requests in the header `Authorization: Bearer <token>`.

When a request is refused, the status and error code point to the cause. A `401 invalid_token` means the token is expired, malformed or revoked. With `403 insufficient_scope`, the token is valid but lacks a required scope. The remaining common error, `403 access_denied`, marks a resource outside the patient compartment.